**Q: An old blog post told me Claude stops for only four reasons: finished, token limit, stop string, or tool call. Still accurate?**

That list is incomplete. The Claude Messages API reports nine values in the `stop_reason` field. The four you describe are `end_turn`, `max_tokens`, `stop_sequence` and `tool_use`. The other five are `pause_turn`, `refusal`, `model_context_window_exceeded`, `schema_enforcement_failed` and `server_timeout`. The last one is in beta and applies to requests with Resumable Messages enabled.

Every successful response carries `stop_reason`, and it explains why Claude stopped generating. A failure to process the request is a different thing: the API reports it as an error, not as a stop reason.